**My manager wants a minimum number of Claude chats per person each week to drive our Claude Enterprise rollout. Good idea?**

It's a mistake to run the rollout that way. Claude Enterprise adoption numbers, including chats per active member, active members by group and connector use, are diagnostics and shouldn't be managed as targets. Once you turn one into a quota, members optimize for the number instead of the work. Use a low figure to decide where to look. If chats per active member are low, for instance, ask whether the group's surfaces and connectors match its workflows. To see what the usage delivers, pair the adoption signals with the outcomes of the work itself.